# `"direct"` and `"scim"` RBAC Groups Compared

RBAC Groups in a Claude Enterprise tenant carry a source type that reflects where the group came from. In the Claude API's beta organization endpoints, a group created with `POST /v1/organizations/rbac_groups` has source type `"direct"`. A group provisioned by an identity provider has source type `"scim"`. The difference matters because the API restricts what it can change on `"scim"` groups.

| Operation | Endpoint | Restriction on `"scim"` groups |
|---|---|---|
| Update the group's name | `POST /v1/organizations/rbac_groups/{rbac_group_id}` | Cannot be modified via the API |
| Add a User | `POST /v1/organizations/rbac_groups/{rbac_group_id}/members` | Membership cannot be modified via the API |
| Remove a User | `DELETE /v1/organizations/rbac_groups/{rbac_group_id}/members/{user_id}` | Membership cannot be modified via the API |
| Delete the group | `DELETE /v1/organizations/rbac_groups/{rbac_group_id}` | Cannot be deleted via the API while a directory is connected |

Three of the four restrictions carry no condition. Renaming a `"scim"` group, adding a User to it and removing a User from it are all unavailable through the API.

Deletion is worded differently. The bar on deleting an identity-provider group through the API applies while a directory is connected, which makes it the one restriction in the table tied to a condition.

Each of these limits is written for groups with source type `"scim"`. A group made through the create endpoint does not have that source type, since API-created groups are `"direct"`.